After a grading pass in Claude Managed Agents (beta), the agent may go back to work on its artifact, or the outcome may end with the rubric met. Another iteration follows when the `span.outcome_evaluation_end` event reports `result` as `needs_revision`. When the rubric is met, the session becomes `idle`, that outcome has reached a terminal state, and the reported value is `satisfied`.